**Our gateway insists on a couple of extra HTTP headers. How do I make `ant` send them?**

Set the `ANTHROPIC_CUSTOM_HEADERS` environment variable. `ant`, the Claude Platform CLI, adds its contents to API requests, which covers cases like a proxy or gateway that requires a header. Write each header as `Name: value`, one per line:

```bash
ANTHROPIC_CUSTOM_HEADERS="X-Team: docs
X-Environment: staging" ant models list
```

You need the latest version of `ant` for this variable. To check what actually goes out, add `--debug`, which prints the HTTP request and response, headers included, to stderr. One exception applies: on Claude Models on Google Cloud (Anthropic managed), the CLI ignores the variable.